**CMEK status messages, side by side**

CMEK (customer-managed encryption key) checks use different wording and triggers in the two Claude products.

| Product | Trigger | Success | Failure |
| --- | --- | --- | --- |
| Claude Platform | Clicking **Verify** next to the key | **Connected** | **Connection failed** |
| Claude Enterprise | Clicking **Add**, then a check of up to 30 seconds | **Encryption key configured.** | **The encryption key couldn’t be added.** |

On Claude Enterprise, adding the key is permanent.